**How customer-managed encryption keys work with Azure Key Vault**

A customer-managed encryption key (CMEK) for Claude is a key that lives in your own vault. On Azure the setup has three stages: you create a key in Azure Key Vault, you give Anthropic access to it, and you put it to use in Claude Platform or Claude Enterprise.

Anthropic reaches the key through a multitenant application named `anthropic-cmek-client-us`, whose client ID is `8635ae1a-3e5d-44e8-a4ed-e0f614466f87`. These are the only values to use; a name or ID that arrives by email or chat should never be trusted. The application asks for no Microsoft Graph permissions.

Its access comes from one Azure RBAC role, **Key Vault Crypto Service Encryption User**, assigned to the application's service principal. The assignment is made on the key itself, from the key's **Access control (IAM)** tab, and not on the vault. With the role, Anthropic can read the key's metadata and use the key to wrap and unwrap other keys.

Several conditions must already hold on the Claude side. CMEK has to be turned on for the organization, the Compliance API has to be on, and Anthropic must have approved the organization for Access Transparency. The person doing the setup is an Organization Admin on Claude Platform, or an Owner or Primary Owner on Claude Enterprise.

The two products also differ in what to prepare. Claude Platform needs a workspace that retains data, and a new workspace is ideal because data that already exists stays under Anthropic's key. On Claude Enterprise, some features turn off or change under CMEK, so learn which ones before you start.